An app that shows the answer in one panel and the model's reasoning in another has to split a Claude API response in two. The Python SDK returns both in the same list, so the code loops over it and branches. Reasoning comes from the `thinking` attribute of blocks typed `"thinking"`, and the answer comes from the `text` attribute of blocks typed `"text"`. The list is `response.content`, and the field to branch on is `block.type`.

```python
reasoning = [b.thinking for b in response.content if b.type == "thinking"]
answer = [b.text for b in response.content if b.type == "text"]
```